# QA test plan: markup checks for Claude buttons

These checks confirm that our rendered pages match Anthropic's HTML samples for Claude Platform OAuth, which is in beta. The reference samples are `sign-in-with-claude.html` for signing in with Claude and `link-your-claude-organization.html` for Linked billing.

| Check | Sign-in button | Linked billing button |
|---|---|---|
| Element | `<a>` | `<a>` |
| Class | `claude-button` | `claude-button` |
| Sample `href` | `/auth/claude` | `/claude/billing/link` |
| Logo `width` and `height` | `20` and `20` | `20` and `20` |
| Logo `viewBox` | `0 0 24 24` | `0 0 24 24` |
| Logo `aria-hidden` | `true` | `true` |
| `fill` of the `<path>` | `#D97757` | `#D97757` |

**Test 1: element and styling.** Each button is a link of the form `<a class="claude-button" href="...">`. The HTML is not enough alone, so confirm that the page also loads the Claude button CSS. Both samples depend on it.

**Test 2: link target.** The two `href` values in the table are sample values for routes on the developer's own back end. Where Anthropic's sample says `/auth/claude`, confirm that our link reaches the route that starts the sign-in. Where it says `/claude/billing/link`, confirm that our link reaches the route that starts the Linked billing approval. A path that differs from the sample passes if it points to the correct route on our server.

**Test 3: logo position.** The logo is an inline `<svg>` that is a child of the `<a>` element and comes before the button's words. Fail the build if it follows the text or sits outside the link.

**Test 4: logo color.** The SVG holds exactly one `<path>`, and that path's `fill` attribute carries the color `#D97757` on both buttons.